Trying the console on a self-hosted Claude Managed Agents server is optional and depends on single sign-on. For the Docker Compose stack, the release ships a mock sign-in provider meant for throwaway data, and it needs port 8080 on your machine to be unused. You enable it by adding a second Compose file through `COMPOSE_FILE`, a variable that must be exported again whenever you open another terminal for `docker compose`. The added file is `docker-compose.oidc.yml`:

```bash
export COMPOSE_FILE=docker-compose.yml:docker-compose.oidc.yml
docker compose up --build -d
```